**Q: First time trying skills here. To use web-artifacts-builder in Claude.ai, I turn it on and then mention it by name in my request, correct?**

Correct, those are the two steps that Anthropic gave in its November 12, 2025 article "Improving frontend design through Skills." Enable the skill first. Then, when building an artifact (the interactive, editable content that Claude displays alongside the chat), ask Claude to use it with this phrase:

```
use the web-artifacts-builder skill
```

The skill guides Claude to build the artifact from multiple files with technologies like React, Tailwind CSS and shadcn/ui, then bundle it into one file.